**Questions and answers: installing SDK clients for Claude Models on Google Cloud (Anthropic managed)**

These answers concern the beta SDK clients for the Claude API that Anthropic operates and developers reach through a Google Cloud project.

**Which languages have a dedicated Google Cloud package?** TypeScript has `@anthropic-ai/google-cloud-sdk`. Run `npm install @anthropic-ai/google-cloud-sdk`, then:

```typescript
import { AnthropicGoogleCloud } from "@anthropic-ai/google-cloud-sdk";
const client = new AnthropicGoogleCloud();
```

C# has one too. After `dotnet add package Anthropic.GoogleCloud`, write `using Anthropic.GoogleCloud;` and create `new AnthropicGoogleCloudClient()`. The C# class name ends in `Client`, and the TypeScript one does not.

**Is one artifact enough in Java?** No. Declare `com.anthropic:anthropic-java-google-cloud` alongside `com.anthropic:anthropic-java`, with both on the same latest version. Take `GoogleCloudBackend` from `com.anthropic.googlecloud.backends` and pass it to the builder:

```java
AnthropicOkHttpClient.builder().backend(GoogleCloudBackend.fromEnv()).build()
```

**What do PHP and Ruby install?** Each pairs the Anthropic SDK with a second package. For PHP the command is `composer require anthropic-ai/sdk google/auth`, followed by `use Anthropic\GoogleCloud\Client;` and `new Client()`. For Ruby it is `gem install anthropic googleauth`, followed by `Anthropic::GoogleCloudClient.new`.

**How does Rust enable the platform?** It uses a crate feature. `cargo add anthropic --features google-cloud` adds it, and `anthropic::platforms::google_cloud::Client::from_env()?` builds the client.

**Which release should be installed?** The latest one, in every language. Existing code may need changes when it moves to the newest major versions, because they send API version `2026-10-21` and some older requests are rejected under it.